Single-profile coverage in Enterprise Frontier Safeguards (EFS) means that one user profile applies to an entire application on Claude Platform. It depends on two conditions holding together: the platform's answer to the question about its end users is No, and the platform is the party that holds the key and bucket. Meeting just one condition is not enough to qualify. The coverage also comes with a restriction, which is that the user profile must be used only with that same key and bucket.